**Q: A teammate told me you can get around our company's MCP restrictions by launching Claude Code with `--mcp-config`, or adding `--strict-mcp-config`. True?**

No. Claude Code's `allowedMcpServers` and `deniedMcpServers` lists filter which configured MCP servers can load, and both lists also filter servers a user passes with the `--mcp-config` flag. Adding `--strict-mcp-config` doesn't bypass either list.

There are exceptions to know about. In-process `type: "sdk"` entries passed with `--mcp-config` aren't filtered by the lists. Some servers also skip the allowlist check, including those an administrator provides through `managedMcpServers`, though a matching `deniedMcpServers` entry still blocks a provided server. Separately, users can broaden the allowlist from their own settings files unless `allowManagedMcpServersOnly: true` is set in managed settings.